Sailing students ask their school's chat assistant about conditions, and the assistant has a function for fetching them. The developer sizes requests by measuring the student's question alone, which leaves out the function's definition. Token counting in the Anthropic Python SDK includes a client tool when its definition is passed in `tools`:

```python
import anthropic

client = anthropic.Anthropic()

response = client.messages.count_tokens(
    model="claude-opus-5-6",
    tools=[
        {
            "name": "get_weather",
            "description": "Get the current weather in a given location",
            "input_schema": {
                "type": "object",
                "properties": {
                    "location": {
                        "type": "string",
                        "description": "The city and state, e.g. San Francisco, CA",
                    }
                },
                "required": ["location"],
            },
        }
    ],
    messages=[{"role": "user", "content": "What's the weather like in San Francisco?"}],
)

print(response.json())
```

With this definition and message on `claude-opus-5-6`, the result is `{ "input_tokens": 403 }`, an estimate that might differ by a small amount from the real request. Client tools and the advisor tool can be counted this way, while other server tools return an error.